# Comparison: Campaign SDK Errors and an Unresponsive Native Service in Zoom Contact Center

"Common Drift and Breaks", the Contact Center troubleshooting guide in the partner-built Zoom plugin for Claude (repository anthropics/knowledge-work-plugins), treats two symptoms whose likely causes both involve the order of operations. In one, calls are made too early. In the other, setup steps happen too late.

| | Campaign SDK methods throw | Native service not responding |
|---|---|---|
| Timing cause | Methods are called before `zoomCampaignSdk:ready` | SDK init executed too late; listeners or delegates attached after service start |
| Key or item cause | Invalid API key or missing campaign configuration | Wrong channel item (`entryId` vs `apiKey` mismatch) |
| Blocking cause | Script blocked by CSP, ad-blockers or the tag-manager path | None listed |
| Check 1 | Add a ready gate before method calls | Move init earlier in the app lifecycle |
| Check 2 | Validate the key, environment and script URL | Validate the item/channel pairing |
| Check 3 | Validate CSP and domain allow lists | Register listeners before `fetchUI` |

The timing fixes point in opposite directions. A ready gate holds Campaign SDK calls back until `zoomCampaignSdk:ready` has fired. For the native service, the guide moves work forward: initialization goes earlier in the lifecycle, and listener registration goes ahead of the `fetchUI` call.

The second check in each list is a validation of values. Campaign code has its key, environment and script URL examined, while native code has its channel item examined against its channel, since an `entryId` versus `apiKey` mismatch is one of the suspected causes.

Only the Campaign SDK entry lists blocking of a script as a likely cause, and its last check turns to CSP (Content Security Policy) and domain allow lists.